`description` on a Claude Managed Agents memory store (beta; a set of text documents that persists across sessions) is read by the agent. The platform passes the text along so the agent learns what the store contains.

```python
store = client.beta.memory_stores.create(
    name="User Preferences",
    description="Per-user preferences and project context.",
)
```

In this Python example, the agent is told that the store holds per-user preferences and project context. Location is handled separately: for each store mounted in the sandbox, a note describing the mount is added to the session's system prompt automatically, telling the agent where to look. C# and Go spell the field `Description`.